**In memory, encrypted, never on durable storage**

When a Claude agent stops resending its history, system prompt, and tool definitions, the API has to keep them somewhere between turns. That place is memory, and durable storage is never used for them. Encryption relies on a key that the server manages. This handling describes message threads, the beta Messages API feature turned on with the `thread` parameter and the `message-threads-2026-08-12` header.